Output space, constrained or open-ended, determines which grader suits an eval of a Claude app. The grader is the method that turns each output into a score or a pass/fail. A constrained space, such as a number, a label from a closed set or structured data, fits a programmatic check. Free-form prose with many valid phrasings is open-ended. A programmatic check is brittle there, and a judge is the better fit.